**Q: Slack handed back a new access token, a new refresh token and a later expiry. Can I reuse my create structs to push them into the Managed Agents vault credential?**

Rotation has its own set of types. In the Go SDK for Claude Managed Agents (beta), call `client.Beta.Vaults.Credentials.Update` with the `OfMCPOAuth` variant of `anthropic.BetaVaultCredentialUpdateParamsAuthUnion`. It points to an `anthropic.BetaManagedAgentsMCPOAuthUpdateParams` carrying the new access token, the new expiry, and the new refresh token inside `anthropic.BetaManagedAgentsMCPOAuthRefreshUpdateParams`:

```go
_, err = client.Beta.Vaults.Credentials.Update(ctx, credential.ID, anthropic.BetaVaultCredentialUpdateParams{
    VaultID: vault.ID,
    Auth: anthropic.BetaVaultCredentialUpdateParamsAuthUnion{
        OfMCPOAuth: &anthropic.BetaManagedAgentsMCPOAuthUpdateParams{
            AccessToken: anthropic.String("xoxp-new-..."),
            ExpiresAt:   anthropic.Time(time.Date(2026, time.May, 15, 0, 0, 0, 0, time.UTC)),
            Refresh: anthropic.BetaManagedAgentsMCPOAuthRefreshUpdateParams{
                RefreshToken: anthropic.String("xoxe-1-new-..."),
            },
        },
    },
})
if err != nil {
    panic(err)
}
```

Both tokens are wrapped in `anthropic.String` here, although they are plain strings in the create structs.